At the monthly tenants' meeting, held on a site built with the Zoom Video SDK for Web, background noise drowns out the chair. Luis, the volunteer developer, needs a sound button for each person and one control that silences the whole room.

The Stream object handles this. `startAudio(options?)` starts audio and `stopAudio()` stops it. `muteAudio(userId?)` and `unmuteAudio(userId?)` mute and unmute, with an optional user ID, and `isAudioMuted(userId?)` returns a boolean that can drive the button's icon. For the whole room there are `muteAllAudio()` and `unmuteAllAudio()`. These two are host methods, so Luis shows that control only when `client.isHost()` returns true.

```typescript
await stream.startAudio();
if (!stream.isAudioMuted()) await stream.muteAudio();
if (client.isHost()) await stream.muteAllAudio();
```